The model chosen for a memory cleanup job in Claude Managed Agents determines which token rates that job is charged at. If a developer selects `claude-opus-5-6`, the work is billed at the standard API token rates for Claude Opus 5.6. Such a job, which merges duplicate memories and folds in insights from earlier sessions, is called a dream and is a research preview feature. There is no need to estimate its consumption afterward, because the dream resource reports exact totals in a field named `usage` (`Usage` in the C# and Go SDKs).